**Do I need locking in my driver? Claude often sends several actions per turn, and I can't tell whether they overlap.**

Calls within one toolset don't overlap. A browser or computer toolset from the Python or TypeScript SDK (beta) runs its calls one at a time, following the order in which Claude wrote them. A `navigate` followed by a `get_page_text` runs in that sequence. When one call fails, that toolset's later calls in the same turn are stopped, so a failed `navigate` means the `get_page_text` after it doesn't run.

Early start (`run_tools_eagerly`, or `runToolsEagerly` in TypeScript) lets calls begin while the response streams, and both rules continue to apply when it's on.